At a planning meeting, a platform administrator called Ngozi is told that the team may adopt a managed kind of Claude agent next quarter. She has two days to prepare and wants both an explanation and a chance to follow a build from the start.

Claude Platform 101 on Claude Academy has a part for this, headed "Managed Agents". It holds two lessons. The first, "What are managed agents?", poses her question in its title. The second is "Building your first managed agent".

Ngozi will find the "Managed Agents" heading fourth in the course's lesson list, between "Extending your agent" and "Building with Claude Code". With only two lessons in the part, she can take "What are managed agents?" on the first day and "Building your first managed agent" on the second.